Three sensitivity tables of 25 cells each add up to 75 formulas in a discounted cash flow (DCF) workbook. All of them share one pattern with different row and column values, so a Python openpyxl loop can write them, as in this pseudocode:

```python
for row_idx, wacc_value in enumerate(wacc_range):
    for col_idx, term_growth_value in enumerate(term_growth_range):
        formula = f"=<DCF recalc using {wacc_value} and {term_growth_value}>"
        ws.cell(row=start_row+row_idx, column=start_col+col_idx).value = formula
```

Calling the work too complex and handing it to the user is therefore an excuse to refuse. Anthropic's dcf-model skill, in the anthropics/financial-services repository, tells Claude that these formulas are a required part of what it delivers.